A cautious developer reads every shell command in his Claude Code transcript. It occurs to him that a command might open with a harmless-looking note and keep its real work on the lines below. Would he see those lines?

Since version 2.1.113, he does. In the Bash tool, multi-line commands whose first line is a comment now show the full command in the transcript. Anthropic's changelog describes the change as closing a UI-spoofing vector, meaning a way for the display to give a misleading picture of a command. A command shaped like this one appears in full:

```bash
# list the TypeScript files
ls *.ts
```

To get this behavior, he needs Claude Code 2.1.113 or a later release.